Sales Navigator Guide by Khalid Saidi, a Claude marketplace plugin offering an independent guide to LinkedIn Sales Navigator, lists two items under "What's included." The first is Guide for Sales Navigator, which connects to skills.khalidsaidi.com. The second is linkedin-sales-navigator, whose description directs Claude to explain Sales Navigator from the author's paraphrased notes on its public help articles. The plugin is not affiliated with LinkedIn.